**Claude Code model configuration**

Model configuration is supported in Claude Code, the Anthropic product for using Claude in the terminal to write, review, and ship code. The term refers to configuring the model that Claude Code works with. In the Claude Help Center, the topic has a dedicated article named "Claude Code model configuration," one of the articles in the Claude Code collection.